**Has Anthropic checked this connector?**

The answer depends on where the connector came from. One that you add to Claude yourself, from outside the directory, links Claude to a service that is unverified. With a custom connector added by URL, Claude can access that service and perform actions within it. For listed connectors the status varies: the Connectors Directory holds both Anthropic-verified connectors and community connectors, a distinction known as connector verification.